**Q: An MCP server advertises an event type with a bad `x-mcp-header` value. Can my client just skip that annotation and keep the event?**

No, the event type itself has to be dropped. In the MCP Events extension proposal (SEP-3415, created 2026-10-05), `x-mcp-header` marks a property in an event type's `inputSchema` so that its value is also sent as an HTTP header. The constraints on `x-mcp-header` values are those of the Streamable HTTP transport, the same ones that apply to tool parameters.

When an event type's annotations violate those constraints, a client MUST exclude that event type from the result of `events/list`, the method that lists a server's event types. It SHOULD also log a warning. Clients on transports other than Streamable HTTP MAY ignore the annotation.